An entry with `reason: "prefix_binding_mismatch"` in a Claude API response's `input_transformations` records a thinking block that was discarded. Its `path` tells where: a location inside a turn kept after the compaction block signals that some validity condition wasn't met for the thinking there. Production traffic on models with preserved thinking, like Claude Fable 5.1, can work this way so that requests go through despite the mismatch. The setting responsible is `thinking.block_binding.prefix_mismatch_behavior` with the value `"drop_block"`, which requires the `thinking-binding-controls-2026-08-01` beta header.